**`Resource` in the Model Context Protocol (MCP), schema 2026-07-28**

`Resource` is the MCP type that describes a known resource the server is capable of reading. Two string fields are required: `name` and `uri`, where `uri` is the URI of the resource. The other seven fields may be left out.

```ts
interface Resource {
  icons?: Icon[];
  name: string;
  title?: string;
  uri: string;
  description?: string;
  mimeType?: string;
  annotations?: Annotations;
  size?: number;
  _meta?: MetaObject;
}
```

A question mark after a field name marks that field as optional.